A city services analyst, Marcus, has Claude sorting residents' emails into categories such as potholes, waste collection and parking. He wants a number for how often the labels are right, but so far he has only skimmed a few results and kept rewording his prompt.

What he needs is a classification evaluation, a test of how accurately Claude assigns categories. The evaluation log of the Claude Cookbook guide "Retrieval augmented generation", published July 2, 2024 and based on the documentation of that time, names two steps to take before running one: develop test cases, and take a look at Anthropic's guide to developing test cases.

Marcus should therefore set the prompt aside, read that guide and build test cases from his emails first. In the same log, an answer that gave "build a strong input prompt" as the second step was marked incorrect.